Whether earlier thinking blocks are kept decides if cached messages survive in Claude prompt caching. Models that preserve them by default keep the cache valid: all Claude Fable and Claude Mythos models, Claude Haiku 5.5, Sonnet models from Claude Sonnet 4.6 onward, and Opus models from Claude Opus 4.5 onward. On any other model, previously cached thinking is stripped from context and the messages after it drop out of the cache, though cached tools and system content are unaffected. The event that triggers this split is passing non-tool results to a request with thinking.